A company that sells a real-estate listing writer built on Claude keeps two organizations: one handles agents' traffic, and the other serves staff coding help. Anthropic has approved it to offer Enterprise Frontier Safeguards (EFS, in beta) to its customers, and an engineer wonders whether both organizations now log Anthropic staff access in a new way.

The logging is Access Transparency, which records Anthropic personnel access to covered data. Offering EFS to customers brings different Access Transparency rules, but only in the organization that carries customer traffic. This holds on Claude Platform, Claude Models on Google Cloud (Anthropic managed), and Claude Platform on AWS. The staff organization keeps the ordinary behavior, where Access Transparency turns on one workspace at a time, for example when EFS is turned on or a customer-managed key is attached.